Sending only the latest messages, instead of the whole history, is possible on the Claude API when the API itself keeps the conversation between requests. That arrangement comes with two limits: it works on a best-effort basis, and the stored conversation lasts only a short time. For that reason the client should go on recording every turn locally, as it would for the default stateless Messages API. The beta feature that offers this is called message threads.